**I wrote handlers for `event_start` and `event_delta` on the assumption that every Claude Managed Agents event stream sends them. Safe assumption?**

It isn't. Those two are live-preview events, and the SSE (server-sent events) stream includes them only when the client opts in with the optional `event_deltas[]` parameter on StreamEvents:

```
GET /v1/sessions/{session_id}/events/stream?event_deltas[]=agent.message
anthropic-beta: managed-agents-2026-04-01
```

This request opts in to previews for `agent.message`. The parameter also accepts `agent.thinking`. A stream opened without `event_deltas[]` still delivers the session's events, but your two handlers will not fire. The `anthropic-beta` header shown is required because Managed Agents is a beta feature.